# How to annotate a web search tool on an MCP server

These steps apply to a server that follows the Model Context Protocol (MCP) specification, version 2026-07-28, and exposes a tool that searches the web without changing anything.

**1. Add the `annotations` field.** It is an optional member of the `Tool` definition, next to `name`, `description` and `inputSchema`. It holds a `ToolAnnotations` object, which gives clients extra descriptive properties about the tool.

**2. State whether the tool changes anything.** Setting `readOnlyHint` to `true` says that the tool does not modify its environment. Write it explicitly, because an omitted `readOnlyHint` defaults to `false`.

**3. State how far the tool reaches.** `openWorldHint: true` says that the tool may interact with an "open world" of external entities, and `false` says that its domain of interaction is closed. Web search is the specification's own example of an open world, and a memory tool is its example of one that is not open. The default is `true`, so a search tool could omit the property, while a memory tool has to set `openWorldHint: false` to be described accurately.

```json
{
  "name": "search_web",
  "description": "Search the web for a query",
  "inputSchema": {
    "type": "object",
    "properties": {
      "query": { "type": "string" }
    },
    "required": ["query"]
  },
  "annotations": {
    "readOnlyHint": true,
    "openWorldHint": true
  }
}
```

**4. Treat the result as a description only.** Both values are hints with no guarantee of accuracy. A client that does not trust your server should never make tool use decisions from them.